**I'm nervous about putting a logger around my blocking hook in Claude Code. Won't the wrapper hide my script's exit code and replace it with its own?**

Not with `log-wrapper.sh`, the example debugging wrapper in Anthropic's December 11, 2025 article on configuring Claude Code hooks. After piping the saved input to the wrapped command, it stores that command's exit code, logs it as "Exit: $CODE", and exits with the same value:

```bash
echo "$INPUT" | "$1"
CODE=$?

echo "Exit: $CODE" >> "$LOG"
exit $CODE
```

The wrapper therefore returns your tool's exit code as its own. That matters because exit codes determine a hook's basic outcome in Claude Code: 0 means success, 2 means a blocking error that prevents the action, and other codes are non-blocking errors.